**We run our own LLM gateway and want people to sign in to Claude Desktop just once, for both their settings and inference. Which bootstrap mode does that?**

Choose the device-code mode, in which your bootstrap server (or the gateway it fronts) acts as the authorization server. A bootstrap server is the HTTPS endpoint that returns each user's configuration. In MDM you set `bootstrapUrl` and nothing else. Claude Desktop finds your authorization endpoints through RFC 8414 discovery and then runs an RFC 8628 device-code grant.

Single sign-in depends on two conditions, both of which must hold: `inferenceGatewayBaseUrl` has the same origin as `bootstrapUrl`, and `inferenceCredentialKind` is `interactive`. When they do, the app reuses the bearer token for inference, so one sign-in covers the configuration fetch and the gateway.